The Zoom plugin's `video-sdk/linux` skill gives two ways to handle audio for a Zoom Video SDK bot on headless Linux with no soundcard. One is installing PulseAudio with `sudo apt install -y pulseaudio`. The other, which the skill recommends, is a virtual audio speaker or mic set up in code. Its session join example attaches a virtual speaker this way:

```cpp
ZoomVideoSDKVirtualAudioSpeaker* vSpeaker = new ZoomVideoSDKVirtualAudioSpeaker();
session_context.virtualAudioSpeaker = vSpeaker;
```